Claude Cowork handles regulatory and compliance analysis by reading a new regulation against two sets of a company's own documents: its product descriptions and its current policies. From that comparison, Claude drafts a compliance brief, also called an applicability brief. The brief covers what changed from the prior rule, which provisions apply to the company and why, and what the company needs to do by when. An example input is the final text of the EU AI Act, read alongside the company's product descriptions and its privacy and AI policies.